**No gap between an XML edit and its check**

Errors introduced while editing `word/document.xml` are caught early when a check follows the edit without delay and is repeated after each fix. A sample Agent Skill for document editing on Claude Platform spells this out for Claude:

```markdown
1. Make your edits to `word/document.xml`
2. **Validate immediately**: `python ooxml/scripts/validate.py unpacked_dir/`
3. If validation fails:
   - Review the error message carefully
   - Fix the issues in the XML
   - Run validation again
```

Steps 2 and 3 together form the validation loop, with `validate.py` as the validator that is pointed at the `unpacked_dir/` directory.